**Q: MCP tunnels in C#: where does the relay token come from?**

It comes back in the response to the call that creates the tunnel. Version 12.52.0 of the Anthropic C# SDK (2026-09-30) began returning the relay `token` in that create response for MCP (Model Context Protocol) tunnels, which were a beta feature in that release. The `token` is described as one-time, so read it from the create response when you make the tunnel.

That release made one more change to the MCP tunnels beta. It added a `transport` object to `Tunnel`. The object is read-only, which means your code can inspect it but does not set it. Both the `token` in the create response and `transport` need C# SDK 12.52.0 or later.